**How Claude creates files: the sandboxed computing environment**

Code execution and file creation is a feature of the Claude apps, available on Free, Pro, Max, Ultra, Team and Enterprise plans on the web, Claude Desktop and Claude Mobile. It works by giving Claude a private computing environment directly in claude.ai. This environment is a sandbox, an isolated container kept separate from the user's own systems. Inside it, Claude writes and runs code in languages such as Python or JavaScript, and draws on common code packages to build documents, spreadsheets and slides.

Four office formats come out of this process: Excel spreadsheets (.xlsx), PowerPoint presentations (.pptx), Word documents (.docx) and PDF files. A finished file can be downloaded or saved straight to Google Drive. Multiple languages are fully supported, both in the user interface and in the generated files, with proper formatting and regional standards.

Because the sandbox runs real code, it serves for more than documents. Claude can write Python scripts for data analysis, process CSV, TSV and other data files that a user uploads, render visualizations as image files such as PNG, and build machine learning models. People also use the environment to debug code snippets or to make GIFs.

How far the sandbox reaches the internet depends on the network egress settings, which govern outbound network access. With network access on, Claude can download and install packages from approved package managers such as npm and PyPI, and reach resources that it needs for file creation and analysis. With **Allow network egress** toggled off, Claude works with pre-installed packages only and code in the sandbox has no internet access, although connectors and artifacts can still send data.